An MCP server that wants to suggest a model for sampling has exactly one specified key for each suggestion: `name`, an optional string such as `"claude"`. If the server adds other keys, the specification currently assigns them no meaning and leaves their interpretation to the client. The object holding the suggestion is `ModelHint`, which appears in the `hints` array of `ModelPreferences` and is deprecated as of Model Context Protocol version 2026-07-28.